A paralegal's script converts contracts into vectors, and some contracts run very long. He needs to decide whether an oversized file should be cut short or should stop the job with an error.

Voyage AI's optional `truncation` argument makes that choice. The Claude Cookbooks embeddings guide describes it as whether to truncate input texts to fit within the model's context length, with three behaviors:

- `True`: over-length texts are truncated to fit within the context length before the embedding model vectorizes them.
- `False`: an error is raised if any given text exceeds the context length.
- Not specified (default `None`): Voyage truncates a text that slightly exceeds the context window length, and raises an error if it significantly exceeds it.

To be alerted whenever a contract is too long, he passes `truncation=False` to `embed()`. The HTTP API's request body accepts `truncation` with the same behavior.